Every question to a ferry operator's timetable bot has to trigger a schedule lookup, so the Java backend, written for Claude Opus 4.8, made the lookup mandatory on each request. Pointed at Claude Opus 5.6, those requests come back rejected.

Claude Opus 5.6 doesn't allow a forced tool call. The `tool_choice` parameter, spelled `toolChoice` in Java and PHP and `ToolChoice` in C# and Go, accepts two types on this model: `auto`, which is the default, and `none`. Breaking that rule can return a 400 error.

The team should set the `toolChoice` type to `auto`, or leave it at its default, and move the demand into the prompt. An instruction such as "Look up the schedule with the timetable tool before answering any question about departures" is how a Claude Opus 5.6 request asks for a tool call.